`max_input_tokens` and `max_tokens` are two read-only Number attributes on each item of the Anthropic Terraform provider's `anthropic_models` data source. The first, `max_input_tokens`, is the maximum size of the model's input context window, counted in tokens. The second, `max_tokens`, is the highest value that the `max_tokens` parameter may take when that model is used. Each item carries the figures for its own model.

```hcl
data "anthropic_models" "example" {}

output "context_windows" {
  value = { for m in data.anthropic_models.example.items : m.id => m.max_input_tokens }
}
```